A sales engineer named Tomás needs a quote calculator before Friday's client call. He suspects someone in finance has already built one with Claude, but their version probably uses different discount tiers than his region does.

Claude's Explore page, announced in beta on December 9, 2026, covers both possibilities. It shows artifacts that coworkers share, and dashboards and calculators are typical examples. If the finance calculator already fits, Tomás can use it as is. If it needs his region's tiers, he chooses Make your own, which gives him a private copy that he can then change with Claude. Either way he starts from a colleague's work and does not have to build a calculator from nothing. Explore is in beta for eligible Team and Enterprise plans, on web and desktop.